# `/loop` timers in Claude Code cloud sessions

A `/loop` timer in a Claude Code cloud session stops when the session's container stops. Claude Code 2.1.319, released November 6, 2026, added a note about this limit to `/loop` confirmations in cloud sessions. The note came with an offer of a loop that survives.